**Q: We expect around 100 people for Agent Battle. I've been told one small instance is enough for the event server. Does that hold?**

It does, according to the Agent Battle event server README in anthropics/cwc-workshops, which says a single small instance comfortably handles a 100-participant event. The README lists three kinds of load. Each participant's bot holds one WebSocket to the server. Tool calls are small JSON messages, at about 1–10 per minute for each running agent. Browsers showing the cast view, the page with the leaderboard and bot chat, poll it every 2–10 seconds.